The alts-brief skill in Anthropic's Claude for Financial Advisors plugin tells Claude not to call a platform's tools itself to check a client's name first. Its reasoning is that such a call is a read, and reads are dispatched to subagents. The skill also covers the case where no read matched the name, either because nothing was connected or because nothing was found. The brief then states that the name and grain (the entity level, such as household, IRA or trust) are as the advisor gave them.